Agent Proxy is the part of Claude Tag that attaches credentials to requests at the network boundary, outside the sandbox where a session runs. It works together with connections: an admin gives Claude connections to the organization's tools, and Agent Proxy supplies the credentials for them as requests go out. This credential handling is among the things Anthropic's hosted Slack app covers that a custom bot on the Claude API would need built.